Tomás computes a weekly rate on Snowflake and needs to decide what the report shows when the denominator is zero: a zero or an empty value. The Snowflake dialect notes in the example skill from `data-context-extractor`, part of the `data` plugin in Anthropic's repository anthropics/knowledge-work-plugins, list two functions under safe division. `DIV0(a, b)` returns 0, and `DIV0NULL(a, b)` returns NULL. If Tomás wants a zero, he uses `DIV0`; if he wants NULL, he uses `DIV0NULL`.

The same example, written for the fictional company ShopCo, uses the first function in its Orders with Returns Rate query:

```sql
DIV0(SUM(CASE WHEN return_amount > 0 THEN 1 ELSE 0 END), COUNT(*)) AS return_rate
```

Here `a` is the number of orders with returns and `b` is the count of all orders.